**Showing an interactive chart or map inside a Claude conversation**

A developer who runs an MCP server for Claude may want users to work with something visual in the chat, such as a map or chart they can interact with. The server can render that kind of interface directly inside the Claude conversation. Interactive UI delivered this way by a Model Context Protocol server is called an MCP App.